The solver heuristics file (`solver_heuristics.md`) of Anthropic's math-olympiad plugin opens with six core moves taken from Pólya's "How to Solve It". They are: recall a related problem, specialize, generalize, drop a condition, work backwards, and introduce an auxiliary element. A related problem here means one with the same unknown or the same structure, not the same problem. An auxiliary element is something absent from the problem statement, such as a new variable, a reflection or a well-chosen function.